**My EFS storage script worked earlier and now returns 401**

*I registered our S3 bucket for Enterprise Frontier Safeguards through the Admin API, came back later, and got a 401 with the same credential. I figured admin tokens lasted indefinitely. What credential is this supposed to use?*

These tokens are short-lived, and the fix for a 401 error is to get a new one. Every Admin API request for customer-owned storage in Enterprise Frontier Safeguards (beta) needs an access token with the `org:admin` scope. There is a second condition as well: the account that owns the token must have the admin role. Both conditions hold whether you call the API with cURL, the `ant` CLI, or an SDK such as Python or TypeScript.